Bogdan, a freelance researcher, opens Claude one morning and the message box no longer offers separate **Chat** and **Cowork** options. He had a half-finished competitor study in Claude Cowork and fears he must rebuild his setup.

His account has moved to the unified Claude experience, where Cowork's features are available from any conversation, apart from some limits. His connectors, skills, artifacts, and files carry over. His Cowork tasks open as they did before, so he can continue the study. He finds it in **Recents** (claude.ai/chats), which lists chats and Cowork tasks together.

One limit matters here: Search doesn't include older Cowork tasks, so he looks for the task by name in **Recents**, or in **Library** with the new look. On Enterprise plans, tasks that ran on the computer also need the **Cowork** setting on for both role and organization.